A 200k-token document is too long for Claude Opus 5.5 to generate through the synchronous Messages API, where output stops at 128K tokens. It does fit within the 300k-token ceiling that is available in beta for batches. Reaching that ceiling takes two things: submitting the work through the Message Batches API, and including the beta header `output-300k-2026-03-24` with the request.